**What comes back after deleting a vault credential?**

*I'm new to this API. When I delete a credential from a vault, do I get an empty response, or is there something to parse?*

There is a body to parse. The Claude API's beta Delete a Credential endpoint returns a `BetaManagedAgentsDeletedCredential` object, which confirms that the credential was deleted. It carries three fields:

- `type`, set to `"vault_credential_deleted"`
- `vault_credential_id`, the deleted credential's unique ID (`vcrd_...`)
- `id`, a deprecated field that always holds the same value as `vault_credential_id`

For new code, read `vault_credential_id` to learn which credential was removed, and leave the deprecated `id` field alone.